Testing a Claude Code plugin marketplace before other people use it takes two separate checks, since each one finds errors that the other misses. One check is a real install from the marketplace on your own computer, done before you share it. The other is validation, which you repeat each time you change something, such as adding an entry to the `plugins` array of `marketplace.json`. For a marketplace directory named `my-marketplace`, the validation command is `claude plugin validate ./my-marketplace`, run in your shell.